Migma is a plugin for Claude, listed on the Claude marketplace at claude.com/marketplace/plugins/migma. Its listing presents it as a way to run a business's entire email marketing from Claude. Migma designs on-brand email campaigns and sends them when the user approves. The listing also claims that Migma "gets better with every send."